**The intent home: folder, directory or repository**

The intent home in Anthropic's AI-native SDLC playbook is the shared, version-controlled place where `intent.md` proto-specs are stored. For a single product, its simplest form is an `intent/` folder in the product repo, which keeps the artifact chain next to the code derived from it. In a monorepo, the home is a directory. A dedicated intent repo adds overhead, and that overhead is only worthwhile when intent spans many repositories.